# A mentoring conversation about Go and C# clients for Amazon Bedrock

*Two engineers are planning a Go worker and a C# web service that call Claude Sonnet 5 through the Messages API on Amazon Bedrock's `bedrock-mantle` endpoint.*

**Junior:** Both projects already create the standard Anthropic SDK client. Can we keep it?

**Senior:** Yes, provided you authenticate with a Bedrock bearer token. In Go, call `anthropic.NewClient()` and supply `option.WithBaseURL()` and `option.WithAPIKey()`. In C#, set `BaseUrl` and `ApiKey` on `AnthropicClient`. The URL is `https://bedrock-mantle.{region}.api.aws/anthropic`, and the token goes where the API key would.

**Junior:** The Go worker has AWS access keys and no token.

**Senior:** Then its requests need SigV4, which is AWS request signing, and the standard client can't produce it. Signing requires the dedicated Mantle client. Python and TypeScript call it `AnthropicBedrockMantle`; Go has `bedrock.NewMantleClient()`:

```go
client, err := bedrock.NewMantleClient(
	context.Background(),
	bedrock.MantleClientConfig{AWSRegion: "us-east-1"},
)
```

**Junior:** And if the C# service switches to signing later?

**Senior:** It replaces `AnthropicClient` with the class from `Anthropic.Bedrock`:

```csharp
var client = new AnthropicBedrockMantleClient(new() { AwsRegion = "us-east-1" });
```

The other languages have counterparts: `BedrockMantleBackend` for Java, `MantleClient` for PHP, `Anthropic::BedrockMantleClient` for Ruby and `bedrock_mantle::Client` for Rust.

**Junior:** Does the choice of client affect the model string?

**Senior:** No. The prefix comes from the endpoint. IDs on `bedrock-mantle` begin with the provider prefix `anthropic.`, so both services send `anthropic.claude-sonnet-5`. A call to Claude Haiku 4.5 would send `anthropic.claude-haiku-4-5`.